Moving between Rivet modules such as Meetings, Phone or Team Chat, a developer can usually expect the same kinds of exports. Two of them are receivers with fixed names, `HttpReceiver` and `AwsLambdaReceiver`. Three are named by suffix: the `*EventProcessor`, the `*Endpoints` wrapper class, and the `*Client` class or classes. Shared surfaces for options, types and errors complete the set. The Zoom plugin's Rivet Reference Map gives this as what each module of Zoom's `@zoom/rivet` package generally exposes.